Claude Sonnet 5.6, the current Sonnet model, costs $2 per million input tokens and $10 per million output tokens, below the $3 and $15 of the legacy Claude Sonnet 4.6. Its reliable knowledge cutoff is October 2026, versus August 2025. Adaptive thinking, where the model decides how much to think, is always on in Claude Sonnet 5.6. Both models have a 1M-token context window and 128K max output on the synchronous Messages API.